**Q: Say I ask my agent to build something with Modern Web Guidance installed. My understanding is that it looks up the guide first and writes the code afterwards. Is that the order?**

That's the order. When you ask a coding agent equipped with the Modern Web Guidance skill to implement a feature, the skill searches for and retrieves the latest best-practice guide before any code is written. The plugin's listing in the Claude marketplace gives this sample request:

```
Add a popover menu using modern web APIs
```

A plain request like that one is enough to invoke the skill. The search and retrieval happen first, and the agent writes the popover code after that.